**An older plugin of ours has a `commands/` folder full of slash commands. Is that format dead, and what should our new Cowork plugins use?**

The legacy `commands/` directory of single-file `.md` slash commands still works in Claude Cowork plugins. New plugins should use `skills/*/SKILL.md` instead. Anthropic's create-cowork-plugin skill gives two reasons: the Cowork UI presents both formats as a single "Skills" concept, and the skills format supports progressive disclosure via a `references/` folder. When scaffolding a new plugin, the skill tells Claude not to create `commands/` unless the user explicitly needs the legacy single-file format.